"I thought we installed it for everyone," writes a claims analyst at an insurer, who can't invite or mention `@Claude` in the claims department's Slack workspace. Yesterday Ruth, the Slack Org Admin, had chosen **Install to entire organization** for the company's Enterprise Grid.

Her install was only the first of two Slack actions that Claude Tag, the product behind `@Claude` in Slack, needs on Enterprise Grid. Each workspace still needs the Claude app added before people there can invite and mention `@Claude`. Ruth, as a Slack Org Owner or Org Admin, does this from the Slack organization admin dashboard, adding the Claude app to each workspace where people will use Claude, claims included. After both Slack actions, an Owner in the Claude organization pairs the Grid with a Grid-wide pairing code.